The night before Evidence class, a second-year student runs a session meant to predict his professor's questions. The questions miss what this professor actually cares about, and he can't tell which setting is responsible.

He uses the law-student plugin from Anthropic's claude-for-legal repository, which keeps a practice profile: a config file describing his classes, bar jurisdiction and learning style. The note that closes the plugin's cold-start-interview skill covers his case: "When a skill's output feels off, that's usually a position to tune. The output will tell you which one." A position is a setting recorded in the profile. The word "usually" matters, since the note doesn't claim that every miss traces back there.

His first step is to read the output to see which position it names. He can then change it in the file:

```
~/.claude/plugins/config/claude-for-legal/law-student/CLAUDE.md
```